**I assumed that if a provider rejects fast mode, Claude Desktop just drops back to normal speed. But one of our gateway users gets failed messages. Why?**

The fallback doesn't happen in every case. In Claude Desktop on third-party (3P) 20.10192.0 or later, the `supportsFastMode` setting works on the Claude API, on Google Cloud's Agent Platform, and through an LLM gateway, provided that the provider offers fast mode for the model. What a refusal does depends on where it comes from:

- If the Claude Console organization doesn't allow fast mode, or Google Cloud refuses a fast request, the Code session continues at standard speed.
- If the Claude API or your gateway refuses fast mode for the model, the user's message can fail until the user turns fast mode off.

Have your user turn fast mode off, then check whether the gateway offers it for that model.